**OAuth client** is a setting in Claude's **Add custom connector** dialog that determines how Claude identifies itself to the authorization server of the remote MCP server you're adding. The setting is shown for every sign-in choice except **API key** and **No sign-in**. Claude selects an option for you, and you should leave that selection in place unless the MCP server's documentation tells you to use a different one.